Port 8410 open on every interface of a self-hosted Claude Managed Agents server means that its listener for the egress gateway has been enabled, since the server doesn't open it otherwise. A caller on this port has to present the gateway's key. The gateway itself is the optional component you run when you want a proxy between the sandboxes, where agents' shell and file tools run, and the internet.